SigV4 authentication, support for short-term API keys, a `workspace_id` setting and region requirements together describe one way of accessing Claude: Claude Platform on AWS. A developer preparing such a connection settles the credentials, the workspace setting and the region, then creates the SDK client meant for this platform. The name of that client is `AnthropicAWS`.